**Two of our apps share one workspace and call different Claude models. Is there a per-model or per-request toggle so that only one app gets Enterprise Frontier Safeguards?**

The workspace is the unit of control. On Claude Platform, once Enterprise Frontier Safeguards (EFS, in beta) is on for a workspace, it covers every request to every model in that workspace, so both of your apps would be covered. To apply EFS to only part of your traffic, split the apps into separate workspaces and turn EFS on only for the one that should have it.

Check which workspace the apps share today. The Default Workspace can't use EFS at all, so if they run there, the app that needs EFS has to move to another workspace.